Meera is reviewing open-source material before her infrastructure team adopts any of it. While browsing Anthropic's On-Call Kit repository on GitHub (anthropics/oncall-kit), she opens a chat log that names an engineer and describes a build-system failure. She wonders whether it records a real outage.

It does not. The file, `test-fixtures/corpus/threads/INC-2028.md`, is a fictional incident thread, and its heading says so: "INC-2028 — 2026-06-24 (FICTIONAL — test fixture)". The people, dates and details in it are made up.

In the invented scenario, alerts-bot reports that a CI alert named `runner-orphans` is firing. Dan Kovac, a fictional on-call engineer, picks it up and checks `runner.available` by pool, the autoscaler logs, and this read-only command:

```
kubectl get nodes | grep NotReady
```

He compares node image and driver versions against the last known good, and finds the root cause: "orphaned agents after spot reclaim." His fix is "reaped." At +14m the metrics return to baseline and he resolves the incident.